An office-chair manufacturer's analyst has two things written down: a one-line task and a checklist for judging the result. The developer helping her needs to know where each goes when starting the agent.

Both fit into one Claude Managed Agents event, `user.define_outcome`, which kicks off a session whose work is graded against a rubric and revised until it passes. The task goes in `description`. The checklist goes in `rubric`, which is not a bare string but an object with `"type": "text"` and the checklist in `content`. A third field, `max_iterations`, is optional; it defaults to 3 and may be at most 20. In Python, where `STARTER_RUBRIC` is the checklist string:

```python
event = {
    "type": "user.define_outcome",
    "description": "Write a competitor-pricing report as report.md",
    "rubric": {"type": "text", "content": STARTER_RUBRIC},
    "max_iterations": 5,
}
client.beta.sessions.events.send(session_id=session.id, events=[event])
```

No `user.message` is sent alongside it.